Before approving a new tool for forty reps, a VP of sales wants to hear what existing users report about speed and quality. For Mutiny, a platform that generates branded sales assets with Claude, the figures come from early customer surveys cited in Anthropic's case study. Users said the product was 4.5x faster for creating sales assets than their previous workflows. Nine out of 10 sales reps said Mutiny gave them an edge in competitive deals. Every respondent rated Mutiny's design quality as meeting or exceeding the bar set by their own designers. All three results are what surveyed users reported early on, so the VP should read them as customer feedback on time saved, deal advantage and design quality.